# Worked example: deploying Claude Desktop on 3P to managed Macs

A company manages its Macs with MDM (mobile device management), and employees have standard user accounts. It owns three Mac hardware models and has two device groups, sales and design, that need different settings. It wants Claude Desktop on third-party (3P), which is Claude Desktop with a managed configuration for third-party inference, pointed at its own gateway.

**Step 1: test the hardware.** The administrator runs the readiness check, which tests whether a device can run the virtual machine that Claude uses for tasks, on three Macs, one per model. Doing this ahead of the broad rollout exposes unsupported models early.

**Step 2: pick the delivery model.** A few group-scoped profiles cover the fleet, which is the case that MDM profiles fit. Since the profiles point at the company's own gateway, no sign-in to Anthropic is needed.

**Step 3: export two profiles.** A profile contains the full configuration, and every device it targets gets identical settings. Sales and design therefore each get a `.mobileconfig` file. The equivalents are a `.reg` profile and the Linux configuration file.

**Step 4: prepare network and security tools.** Macs that can't reach `downloads.claude.ai` take the offline installation path. Where binary-authorization or EDR (endpoint detection and response) software runs, Claude Desktop's programs must be allowed.

**Step 5: push the profiles, then the app.** With the configuration already present, a user's first launch opens straight into the third-party deployment. The administrator deploys the `.pkg` installer (Claude PKG), which is the one for MDM deployment to Macs with standard user accounts. The other macOS installer is the `.dmg` from claude.com/download, where the user drags **Claude.app** to Applications.